**Honestly I never remember slash commands. Does that mean the Firecrawl plugin is going to be a pain for me in Claude Code?**

It shouldn't be, because the slash commands are only one way in. The Firecrawl plugin's tools also work directly in conversation, so you can simply ask Claude for what you want. You might ask it to scrape a URL, to search the web for information on a topic, or to gather competitive research across multiple sites. Commands such as `/firecrawl:scrape` and `/firecrawl:search` remain available whenever you prefer to name the action explicitly.